While running old and new versions of an expense bot side by side, a QA engineer sends "Need approval for the thing". The OpenAI version crashes her test script, and the Claude version simply prints a sentence. Both results are expected. In the OpenAI Agents SDK, a blocking input guardrail raises `InputGuardrailTripwireTriggered`, which the caller must catch:

```python
from agents.exceptions import InputGuardrailTripwireTriggered

try:
    result = await Runner.run(agent, msg)
    oai_out = result.final_output
except InputGuardrailTripwireTriggered:
    oai_out = "[guardrail: InputGuardrailTripwireTriggered]"
```

In a Claude Agent SDK port in Python, the input check is a plain function that supplies its own rejection text:

```python
import re

def has_dollar_amount_check(user_input):
    if re.search(r"\$\d+", user_input):
        return True, None
    return False, "I need a dollar amount to process this. Please include one (e.g., '$47')."
```

The run function returns that text before opening a `ClaudeSDKClient`, so the agent never runs and there is no exception to handle.